**Helpful tool use goes ahead, uninvited actions stop**

Suppose you allowed a Claude Tag task in a Slack channel to use your personal connectors, the tools linked to your claude.ai account. For one kind of tool permission, Claude proceeds with no prompt whenever the tool serves your request, while auto mode halts anything that seems risky or uninvited, like opening a ticket you never requested. That behavior belongs to tools you yourself marked **Needs approval**. Cowork's auto mode gives this setting identical treatment.